**Q: I've used assistants that say "there might be a community server, go have a look." Will the Claude for Manufacturing plugin hand me that homework too?**

Its `custom-connector` skill counts that as skipping the rung. Claude is told to search for a community MCP (Tier 2 of the access ladder) with the tools available and report the results marked community and unverified. Where the session has no search tool, it says the rung was not checked and why. It must then land on a tier in the same turn, with reasons: Tier 2 found and reviewed, or Tier 3, the API route, because nothing at Tier 2 was found or fit. Deferring the Tier-2-versus-3 call to you does not count as a landing.